**Q: I'm new to running Claude through Microsoft Foundry. Is there just one way it's hosted, or do I have a choice to make?**

There are two hosting options for Claude in Microsoft Foundry. One is called Hosted on Azure, and the other is called Hosted on Anthropic.

The distinction matters for some data handling arrangements and not for others. Legacy zero data retention (Legacy ZDR), for instance, is available to eligible customers under either option, on request and with Anthropic's approval. HIPAA readiness differs between them: both options need a Business Associate Agreement (BAA) with Anthropic and the HIPAA configuration enabled on the Azure subscription, while deployments hosted on Azure also need a BAA with Microsoft.